**Looking for a switch that doesn't exist**

A high school geography teacher heard that Claude can draw charts inside a conversation. She spent ten minutes searching the settings for a toggle before her next class and found nothing.

There is nothing to turn on. Custom visuals, the diagrams, charts and interactive visuals that Claude builds inline in its reply, need no setting. Claude decides when a visual would help, based on what is being asked. She can also request one directly with phrases such as:

- "draw this as a diagram"
- "show me how this changes over time"
- "chart this data"

For her lesson, she can paste a table of city populations by decade and write, "Show me how this changes over time." Custom visuals are in beta and available to all Claude users on web and desktop, in chat and Cowork, but they don't render on Claude for iOS or Android.